Marta maintains a small invoicing service that calls Claude through an old pinned copy of the Anthropic TypeScript SDK, version 0.5.8. While she debugs odd replies, the parsed result is not enough for her. She wants the unprocessed HTTP response itself, so she has been repeating each call by hand outside the SDK to look at it.

The SDK's client covers this need once she upgrades. Version 0.6.0 of the Anthropic TypeScript SDK (anthropic-sdk-typescript), released on 2023-08-12, added client support for accessing the raw response object, meaning the response as it arrived rather than only the data parsed from it. Her pinned 0.5.8, released on 2023-07-22, predates that change. Moving the dependency to 0.6.0 or later lets her reach the raw response through the client and drop the duplicated manual calls.